**Which key and which organization does a channel removal need?**

Before running Python SDK code that calls `client.beta.organization.claude_tag.slack_channels.delete` to remove a Slack channel, confirm two things. The organization has to be a Claude Enterprise organization, since no other kind has access. The `ANTHROPIC_API_KEY` environment variable has to hold the Enterprise Admin API key. The feature behind the call is the Claude Tag API, which is in beta under the header `experimental-claude-tag-2026-10-21`.